**When an agent's window keeps filling up**

An agent that accumulates tool results, reasoning and messages without limit can break in two ways. It may run into the context-window limit, and on a smaller window that ends the task outright. Or it may stay under the limit while piling up enough tokens that recall degrades meaningfully, an effect called context rot. One Claude API tool covers both cases: compaction, which swaps the older history for a model-written summary. Developers turn it on with the `compact_20260112` context edit and the `compact-2026-01-12` beta.